The `/draft-response` skill in Anthropic's customer-support plugin includes an approach for sharing good news with a customer, such as a feature launch, a milestone or recognition. The message leads with the positive outcome and connects it to the customer's specific goals or use case. It suggests next steps to capitalize on the news and expresses genuine enthusiasm.